**Matching a PDF workload to a Claude API feature**

When the same PDF is analyzed again and again, performance improves with prompt caching. If the job is a high volume of documents, the fit is batch processing with the Message Batches API. Where particular details must be pulled from a document and passed along as inputs to a tool, the feature is tool use. Each of the three can be paired with PDF support.